Omar is finishing preparation for a review when two of his firm's systems turn out to report different figures for the same family. He doesn't want to walk in with a brief that lists both numbers and leaves him to guess.

The `pre-meeting` skill in Anthropic's Claude for Financial Advisors plugin tells Claude that when two systems it pulled from disagree on a material fact, it should stop and put the disagreement to the advisor as a blocking question before the brief is finalized, rather than presenting both. Omar would see that question and answer it first.

A further rule covers very large gaps. If the disagreement is by orders of magnitude for the same household, the Magnitude-Conflict Convention applies: Claude names the conflict and excludes the outlier's figures from every table and total rather than quoting them as evidence.